**400 errors for setup and parameters in the Claude for Government Analytics API**

These 400 errors from the Claude for Government Analytics API (beta) each have a specific fix:

- `The analytics API is not enabled for this organization.`: turn on the **Analytics API** setting.
- `beta_header_required`: send the `anthropic-beta` header.
- `Extra inputs are not permitted`: check the parameter's name, including its `[]`.
- `must be an RFC 3339 timestamp with a UTC offset`: use the form `2026-10-01T00:00:00Z`. If you build the URL yourself, write a `+` in an offset as `%2B`.

The beta header looks like this:

```http
anthropic-beta: analytics-usage-cost-2026-08-24
```